**We have agents on both Claude Opus 5 and Claude Opus 5.5 in Claude Managed Agents. Can I set `speed: "fast"` on all of them regardless of where they run?**

That depends on the platform, because the two models differ. In Managed Agents (beta):

- Claude Opus 5.5 accepts `speed: "fast"` on the Claude API and on Claude Models on Google Cloud (Anthropic managed).
- Claude Opus 5 accepts it on the Claude API only.

On the Claude API, then, both groups of agents can use fast mode. On Claude Models on Google Cloud (Anthropic managed), only the Opus 5.5 agents can. The setting goes in the `model` config object:

```
{id: "claude-opus-5-5", speed: "fast"}
```

This list describes Managed Agents specifically. Check fast mode availability separately for Messages API requests and other platforms.